Grounding coding agents in what an organization knows is the stated purpose of one plugin in the Claude marketplace. Its listing presents that goal in its opening words and ties it to the organization's agent context graph, from which the plugin retrieves. The plugin that makes this claim is AWS Context, built by Amazon Web Services.